Most questions sent to a garden-planning app are quick: when to sow peas, how far apart to set tomatoes. Now and then a user in the same chat asks for a four-year crop rotation across twelve beds. The developer, who calls Claude through Amazon Bedrock's InvokeModel API, currently starts a separate conversation for the hard requests so Claude can work harder on them.

Per-message effort, a beta feature, changes effort inside one conversation. In an InvokeModel request on the `bedrock-runtime` endpoint, a message with `role: "system"` can set `output_config.effort`, and the app can insert one just as the rotation question arrives. The request must meet two conditions together. It has to send the `mid-conversation-output-config-2026-07-01` beta, and it has to use a model listed for Amazon Bedrock (`bedrock-runtime`) under per-message effort availability. Missing either one can produce a 400 error.